**Is there an official place to learn how to build things with Claude?**

*Question:* I want to go past chatting and actually build something with Claude. Is there a learning site with developer topics grouped together?

*Answer:* Yes. Claude Academy, at academy.claude.com, has a collection called "Build with Claude." Its scope is three areas: Claude Code, the Claude API, and agents. Within those areas you can learn how Claude Code works, make a first API call, write skills, split work across subagents, build an MCP server, and test prompts with a small eval. The collection is at academy.claude.com/collections/build-with-claude.